Text embeddings are numerical representations of text. Because each piece of text is turned into numbers, you can measure how close two pieces of text are in meaning, a property called semantic similarity. Developers building on Claude Platform use embedding models for tasks such as search, recommendations, and anomaly detection.